**When I'm reading a single subagent's event stream, what tells me to stop looping?**

Break on the `session.thread_status_idle` event. In a Claude Managed Agents multiagent session (beta), each agent runs in a thread whose events you can stream separately, for example in Python:

```python
client.beta.sessions.threads.events.stream(thread_id, session_id=session_id)
```

When `session.thread_status_idle` arrives on that stream, check its `stop_reason` just as you would for the session-level `session.status_idle` event, since the field has the same shape in both. The reason matters because idle covers different situations. The thread may be awaiting input, or it may be paused at the session's shared budget, in which case `stop_reason` is `budget_reached`.